The Ordinal connector for Claude can boost posts to Slack, and it can track Amplify links to see who engaged. Both abilities appear in the Claude marketplace listing for Ordinal, a LinkedIn-first social media platform for B2B teams. The connector's tools include `ordinal_list_slack_boosts`, `ordinal_list_amplify_links` and `ordinal_list_amplify_engagers`.